**Q: Which team-level workflows has Rakuten built on Claude Code?**

Anthropic's Rakuten case study names two augmented workflows. The first is AI-powered code review, which provides instant feedback on pull requests. The case study says this improves both code quality and development speed.

The second is parallel development, in which Rakuten runs multiple Claude Code sessions simultaneously. Its purpose is to eliminate bottlenecks and accelerate feature delivery. With these workflows in place, according to the case study, Rakuten's teams ship features in days instead of weeks.